**`prompt-audit` report on Claude Code configuration**

`prompt-audit`, run as `/doctor prompt-audit` or `/checkup prompt-audit`, audits CLAUDE.md files, skills, agents and commands for prompting patterns written for older models. Claude Code 2.1.283 (September 25, 2026) improved it for Claude Code configuration in two ways. Stale paths, stale commands and contradicting instruction files were placed first in the report, and thinking keywords that Claude Code documents were kept.

```
/doctor prompt-audit
```